Omar has changed how a public helper in the Anthropic SDK for Python is called. The code and tests are finished, and he is wondering what written material needs attention and what tone it should take. His first draft refers to the library by a nickname and explains which internal folder the helper sits in.

The CLAUDE.md guide of the anthropic-sdk-python repository asks contributors to keep docstrings, `helpers.md` and `tools.md` accurate when the API changes. Omar therefore checks all three for text that describes the old call.

The guide also says who that text is for. Public docs are for users, so they call the package "Anthropic SDK for Python" and leave out internal layout. Omar replaces the nickname with that exact name and removes the passage about the folder.